**Self-hosted workers in Claude Managed Agents: the two deployment axes**

Claude Managed Agents can run an agent's tool calls on infrastructure that you operate. The process that takes sessions from the queue on your side is called a self-hosted sandbox worker. This capability is in beta, is enabled with the beta header `managed-agents-2026-04-01`, and is offered on the Claude API and on Claude Platform on AWS.

A deployment is defined by two independent decisions. The first concerns how the worker claims work, and the second concerns where each claimed session executes.

On the first axis, an *always-on* worker is a long-lived process that keeps polling the queue. All of its network traffic is outbound HTTPS, which means Anthropic never needs to reach an endpoint of yours. A *webhook-triggered* worker sleeps until the `session.status_run_started` event arrives, and then its handler begins polling. No poller sits idle between sessions, but you must host a webhook endpoint that is reachable from Anthropic.

On the second axis, the *in-process* pattern has the worker that claimed a session execute that session's tool calls itself, in a single working directory shared across sessions. The alternative is *sandbox per session*, in which each claimed session gets a newly launched sandbox.

The self-hosted sandboxes quickstart occupies one corner of this grid. It starts a single `ant` CLI worker, which polls without pause and handles every session inside one process. In the terms above, that setup is always-on and in process.